A backend developer works on a client engagement mostly from her terminal. Her teammates' chat spend shows up under the client's charge code, and she wants her coding sessions counted there too.

Project tags in Claude Enterprise, in beta as of November 6, 2026, group spend by codes such as a charge code. They cover chat and Cowork in a project. Claude Code in the terminal or on desktop is covered as well, but only once the project ID is added to settings.json as `attributionProject`:

```json
{
  "attributionProject": "YOUR_PROJECT_ID"
}
```

She replaces the placeholder with the ID of the tagged project. She should do it before starting the work, since earlier spend isn't tagged. The setting applies to the terminal and desktop; Claude Code on the web isn't covered by project tags.